Three problems on a Salesforce deal draw a flag: a stage discrepancy in `StageName`, which is never corrected directly; an `Amount` that a recent email or meeting suggests has changed; and a `CloseDate` that has already passed while the opportunity is open. To find the right deal, `Name` is fuzzy-matched to the email subject or meeting title, and `IsClosed` narrows things to the open pipeline. `NextStep` is read too, and the deal's owner (`OwnerId`, `Owner.Name`) is displayed without being altered. These Opportunity reads belong to `crm-autopilot`, a skill in Anthropic's small-business plugin.